# Pending loops don't keep a remote Claude Code container alive

In a Claude Code remote session, a loop that is still pending does not hold the container open, so it should not be relied on to keep the container running. Because of this, the release of June 10, 2026, version 2.1.172, no longer promoted one command in remote sessions. That command was `/loop`.